**Automating workflows and managing permissions in Claude Code**

Managing permissions and safety in Claude Code comes down to three tools: the `/permissions` command, auto mode and `/sandbox`. The last depends on sandboxing, a capability that starts off disabled and that organization policy can block. Turning repeated workflows into automation relies on a different trio, namely the `--agent` flag and two directories, `.claude/agents/` for agents and `.claude/skills/` for skills.